Claude's edit to a budget workbook failed, and Samira, a school bursar, asks her IT contractor what technical details Anthropic gets from Claude for M365 in the background. He had guessed it was only a count of errors.

The add-in's diagnostic traces, logs, and metrics sent to Anthropic cover more than that. They contain counts, durations, error types, the Office API call that failed, the model, request IDs, the names of built-in tools, the Office app and its platform, and a session ID. Traces add the Office version and, when the user signs in with a Claude account, the organization ID.

For Samira's failure, the diagnostics can show Excel, her platform, and which Office API call failed. If her school had a custom OpenTelemetry collector's settings loaded, traces and logs would go only to that collector, while metrics would still go to Anthropic.